**How risk detection is billed in self-hosted Claude Managed Agents**

Risk detection is a feature of self-hosted Claude Managed Agents that runs checks over agent sessions. A check is one pass over a set of sessions, and during that pass the sessions are reviewed by a model. Because a model does the reviewing, every review carries a model usage cost.

The model behind each review is Claude Haiku 5.5. Risk detection reaches it through the inference provider that your server uses, meaning the service your self-hosted server sends its model calls to. The billing relationship follows that route: the inference provider bills you for the review calls. For the rates of Claude Haiku 5.5 on the Claude API, consult the Claude Platform model pricing page.

How much gets reviewed depends on which check is running. The first check looks back over sessions from the last 28 days. From then on a check runs daily and covers the sessions that are new or have changed since the previous check.

Two questions therefore frame the cost of risk detection. The first is who charges for it, and the answer is your server's inference provider, for calls to Claude Haiku 5.5. The second is what drives the volume, and the answer is the set of sessions in scope: a 28-day window once, followed by each day's new and changed sessions.